For an AI security server's verdict to determine the fate of a covered upload on claude.ai, one setting isn't enough. The upload has to fall inside the rollout percentage and outside shadow mode, and the organization needs both **Enforce verdicts** and **Check files** switched on. Those are the conditions of the standard flow for file checks, the Inference hooks feature in beta for Claude Enterprise. File checks are additionally subject to **Limit by role**.